`publicNetworkAccess` and `networkAcls.defaultAction` are the Azure Key Vault network properties to check for a Claude customer-managed encryption key (CMEK). `publicNetworkAccess` must be `"Enabled"`, because private endpoints aren't supported. `networkAcls.defaultAction` can be `"Allow"`, or it can be `"Deny"` when Anthropic's outbound IP addresses are listed in `ipRules`. On a `"Deny"` vault, run your `az keyvault key` commands from an address that the vault allows.

```bash
az keyvault show --name <your-vault-name> \
  --query "{pub:properties.publicNetworkAccess, net:properties.networkAcls.defaultAction, ipRules:properties.networkAcls.ipRules}"
```